A research engineer has Claude Code look things up on the web many times a day while he compares open-source libraries. He wants to decide for himself which model does the searching and writes the summaries of what it finds.

The environment variable `CLAUDE_CODE_WEB_SEARCH_MODEL` is the control for that. Claude Code 2.1.349 (December 16, 2026) added it to choose the model that runs web searches and summarizes the results. The one variable covers both jobs, searching and summarizing.

He sets it in his shell before starting Claude Code, replacing the placeholder with the model he wants:

```bash
export CLAUDE_CODE_WEB_SEARCH_MODEL="<model>"
claude
```

Because the variable was introduced in 2.1.349, he runs `claude --version` first to make sure his installation is that version or newer.